The deciding level in Claude Tag's order of precedence is the first Bundle level (channel, workspace, Slack defaults, then wider) holding a domain entry or credential that matches the request. In an Anthropic-hosted environment, a matching block entry there means refusal, regardless of any allow entry or Bundle credential at that same level. With only an allow entry or a credential matching, Agent Proxy lets the request pass. So a workspace block on `api.example.com` does not stop a channel whose attached Bundle allows that host. Entries are managed through the beta Claude Tag API, available only to Claude Enterprise organizations.